**Stepping ahead one page of sessions and back again with Python**

Seeing pagination work with only a few Claude Managed Agents (beta) sessions takes a small page size, such as `limit=1`. The Python SDK call is `client.beta.sessions.list`, here filtered by `agent_id`. Passing `page=first_page.next_page` moves ahead, `page=second_page.prev_page` returns, and `.data` holds each page's sessions. Code that never goes backward can loop over the page object itself.

```python
first_page = client.beta.sessions.list(limit=1, agent_id=agent.id)
second_page = client.beta.sessions.list(
    limit=1, agent_id=agent.id, page=first_page.next_page
)
for listed_session in second_page.data:
    print(f"{listed_session.id}: {listed_session.status}")

previous_page = client.beta.sessions.list(
    limit=1, agent_id=agent.id, page=second_page.prev_page
)
```